**If the thinking text is hidden, can I leave it out of my cost and `max_tokens` estimates?**

*I'm sizing limits for a Claude Opus 5.6 job. The `thinking` blocks come back blank, so I was only counting the visible answer.*

Count the thinking too. On Claude Opus 5.6, thinking tokens are billed as output tokens and count toward `max_tokens`, even when their text isn't returned. An empty block is the default display behavior, not a sign that thinking was free, so set `max_tokens` with room for thinking as well as the answer.

Turning thinking off isn't possible on Claude Opus 5.6. To spend fewer thinking tokens, lower the effort level, which controls how much the model thinks and defaults to `medium`. In the Python SDK:

```python
output_config={"effort": "low"}
```